**I have an async job that's hung for good. My wait limit expired, I answered, and Claude simply called `wait` again. How do I get out of this?**

The time limit on the Claude API's wait tool covers a single wait, and Claude is free to call `wait` again afterward. To give up on an async call that will never finish, end the call itself.

For each wait, the limit is whichever is smaller: the `timeout_seconds` that Claude passes in the call or the `max_wait_seconds` in your wait tool entry. If neither is set, no limit exists, so consider adding your own. Holding a wait for very long has a cost too, since a wait that outlasts the cache's lifetime loses the cache.